`allowedEgressHosts` is the egress allowlist of Claude Desktop on third-party (3P), the list of hosts that an administrator opens to the agent's network activity. In Code sessions, Claude Desktop delivers the list to Claude Code as managed settings, and two parts of Claude Code receive it: its own Web Fetch tool and its shell sandbox. One exception applies. If Claude Code managed settings that the administrator deploys separately take precedence, the list doesn't reach Claude Code this way.